A forum tip told the developer of a chess club's pairing tool to sign with `-copy_extensions`. It ran on her desktop but not on the club's older server, which has OpenSSL 1.1.1. That option exists only in OpenSSL 3.0 and later.

She is generating certificates for the manual Docker Compose install of MCP tunnels on Claude Platform (research preview), which accepts `openssl` 1.1.1 or later. Supplying extensions through `-extfile` keeps signing working on 1.1.x:

```bash
cat > data/tls.ext <<EOF
subjectAltName = DNS:${TUNNEL_DOMAIN},DNS:*.${TUNNEL_DOMAIN}
authorityKeyIdentifier = keyid,issuer
extendedKeyUsage = serverAuth
EOF

openssl x509 -req -in /tmp/server.csr \
  -CA data/ca.crt -CAkey data/ca.key -CAcreateserial \
  -out data/tls.crt -days 90 \
  -extfile data/tls.ext
```

Here `/tmp/server.csr` is the server's signing request, and `data/ca.crt` with `data/ca.key` is the self-signed certificate authority created earlier. The result, `data/tls.crt`, is what the proxy serves.